Allium is a plugin listed in the Claude marketplace for querying blockchain data. Its listing says that it covers 135+ chains and that users can search schemas, run SQL, and build queries, charts and dashboards in Allium Explorer. The listing names six components, one command (`/allium-query`) and three agents that come with the plugin.